**I thought only `always_ask` could hold up a tool call in Claude Managed Agents. Mine is on `auto` and it's stuck. What do I send from Python?**

Both policies can pause a call. It happens under `always_ask`, and also under `auto` when no determination was reached. The paused event has `evaluated_permission` set to `"ask"`. Resume it with a `user.tool_confirmation` event that puts the paused event's `id` in `tool_use_id`:

```python
client.beta.sessions.events.send(
    session_id=session.id,
    events=[{
        "type": "user.tool_confirmation",
        "tool_use_id": event.id,
        "result": "deny",  # or "allow"
    }],
)
```

The `result` is either `"allow"` or `"deny"`. For an unattended run, send `"deny"`, and never answer `"allow"` to every paused call.